Two questions settle which Compliance API endpoint fetches a Claude Enterprise file or artifact: where did the ID appear, and is content or metadata alone needed? IDs appear while reading chat messages (in `files`, `generated_files` or `artifacts`) or while reading a project's attachments, since these items are downloaded by ID and have no listing of their own. The single exception covers Claude Docs documents and the other artifacts enumerated by List code artifacts.